The flashcards skill in Anthropic's law-student plugin logs results when a `--session <n>` run, a focused session of N cards, comes to an end. It appends an entry to `session_history` in `study-plan.yaml`. Should that file not exist, it writes to `~/.claude/plugins/config/claude-for-legal/law-student/session-history.yaml` instead. The skill's example entry shows the fields:

```yaml
session_history:
  - date: 2026-05-08
    subject: Contracts
    type: flashcards
    n_cards: 5
    right: 3
    partial: 1
    wrong: 1
    stuck_topics: [parol-evidence-rule]
```